Before launching an IT helpdesk agent on Claude Sonnet 5.5, a team lead must estimate how much cheaper long sessions become when repeated context isn't billed at full price.

The relevant Claude API feature is prompt caching, which stores a prompt prefix for cheaper rereading. Anthropic re-priced the recorded tokens of three 40-request triage sessions on Claude Sonnet 5.5 (5-minute cache, no pauses). At list prices as of October 12, 2026, a session averaged $0.51 USD, against $3.70 USD with every input token at the input price. That is a saving of 86%, a factor of 7.3.

The cache-read price matters to the estimate. Claude Sonnet 5.5 now lists reads at $0.10 USD per million tokens. At its launch price of $0.20 USD the saving is 82%, so the gain over Claude Sonnet 5's 83% comes from cheaper reads. The lead should use the current price for the chosen model.